Getting ready for a particular sales meeting can start from the single outcome it must produce. From there, the seller needs to know the attendees, the way each of them takes in information, what has changed at the account, and what the ask will be. The Humantic AI plugin in the Claude marketplace assembles this preparation with its skill named `meeting-prep`.